**Q: Prerequisites and platform limits for credential masking in srt?**

Masking in Anthropic Sandbox Runtime (`srt`) is the `mode: "mask"` setting under the `credentials` option: the sandboxed command sees a sentinel, and the proxy substitutes the real value back on egress.

It requires `network.tlsTerminate`, so that the real value only leaves over a verified TLS connection. Setting `credentials.allowPlaintextInject` opts out of that requirement.

The platform limit concerns files listed in `credentials.files`. They are masked on Linux only, and macOS denies a masked file instead of substituting a sentinel.